# Checklist: choosing a minimum version of the Claude Agent SDK for TypeScript

A team that pins `@anthropic-ai/claude-agent-sdk` can work down this list and take the highest version that applies.

- [ ] **We need token budget awareness: 0.2.84.** This release brought the `taskBudget` option, an API-side feature meant for pacing tool use inside a token limit. It also exported `EffortLevel`, defined then as `'low' | 'medium' | 'high' | 'max'`, so that consumers could reference effort values directly.

- [ ] **We need a fast first query: 0.2.89, or 0.2.111 for the public API.** `startup()` warms up the Claude Code CLI subprocess before `query()` is called. The reported gain was about 20x on the first query, in cases where the startup cost can be paid in advance. It first shipped in 0.2.89, and 0.2.111 made it and `WarmQuery` part of the public TypeScript API.

- [ ] **We need the dependency security fixes: 0.2.101.** GHSA-5474-4w2j-mq4c and transitive hono advisories were resolved by bumping `@modelcontextprotocol/sdk` to `^1.29.0` and `@anthropic-ai/sdk` to `^0.81.0`.

- [ ] **We need Opus 4.7: 0.2.111.** The model became available in this release, which was announced as required for using it.

- [ ] **We want the native executable: 0.2.113.** From this release on, the SDK spawned a native Claude Code binary in place of bundled JavaScript. The binary is delivered as an optional dependency for each platform, so review how the deployment installs optional dependencies.

A team that needs both Opus 4.7 and `taskBudget` would set its floor at 0.2.111.